**Keeping plugin MCP servers out at any address (Claude Desktop on 3P)**

A blocked MCP server can stay reachable to plugins in a third-party (3P) Claude Desktop deployment when it answers at a different IP or host name, or when a plugin's local server sits in front of it. The reason is that block-list entries in `deniedPluginMcpServers` (version 2.16120.0 onward) match addresses only. Shutting plugin servers out regardless of address calls for the other key, `allowedPluginMcpServers` (version 2.2553.0 onward), which lists the URL patterns of the remote servers that plugins can connect.